**`mcpToolTimeoutSec` in Claude Desktop**

`mcpToolTimeoutSec` is a managed configuration key of type `integer` that sets the timeout for MCP (Model Context Protocol) tool calls. Claude Desktop added it in v1.37937.0, dated 2026-08-25. That spelling is the MDM key name, used in plist or registry deployment. JSON configuration for non-MDM users or Bootstrap shortens the name to `toolTimeoutSec` and nests it under `mcp`.

```json
{
  "mcp": {
    "toolTimeoutSec": "<integer>"
  }
}
```